Connecting an agent to GitHub's MCP tools takes two linked entries in a Claude Managed Agents (beta) agent definition, and neither one contains a credential. One entry says where the server lives and gives it a name. The other adds that server's toolset to the agent's tools by repeating the name. Written as Python SDK arguments to `client.beta.agents.create`, they are `mcp_servers` and an `mcp_toolset` inside `tools`:

```python
mcp_servers=[{"type": "url", "name": "github", "url": "https://api.githubcopilot.com/mcp/"}],
tools=[{"type": "mcp_toolset", "mcp_server_name": "github"}],
```